**Guidance on model selection for single-cell experiments**

Selecting a model, tuning its parameters and following best practices are needs that arise with scATAC-seq data, spatial transcriptomics, experiments run in multiple batches, and multimodal assays such as multiome or CITE-seq. A researcher facing any of these can equip Claude, in Claude.ai or Claude Code, with a skill that is especially helpful for such work: the scVI-Tools skill bundle, based on scvi-tools and the scVerse ecosystem.